**Q: I'm new to insurance and assumed that most of the decisions are already made by rules engines. Didn't DXC say something like that in its Claude case study?**

No, DXC's estimate points the other way. Bill Pieroni, DXC Technology's Global AI, Strategy & Growth Executive, estimated in Anthropic's case study that 70% of the industry's key decisions rest on human judgment rather than structured rules. He named two such decisions: underwriting, meaning whether to take a risk and at what price, and claims, meaning what to pay and when. Pieroni called them "two decision points which drive 100% of the value this industry creates for its shareholders, its policyholders, and society as a whole." The volume is large too. "For an average carrier, millions of these decisions are made in less than an hour," he said.